# Glossary of Managed Agents cloud environment terms

These terms belong to Claude Managed Agents, a beta feature under the header `managed-agents-2026-04-01`. Field names use Python SDK spelling.

**Environment.** A reusable definition of the sandbox in which an agent runs. You create it once, and multiple sessions may refer to it.

**Sandbox.** The isolated, fresh Linux container that each session receives. Sessions that share an environment still have separate sandboxes.

**`environment_id`.** The session parameter that takes the environment's ID as a string. With an existing `agent` and `environment`:

```python
session = client.beta.sessions.create(
    agent=agent.id,
    environment_id=environment.id,
)
```

**`packages`.** The `config` field that installs software before the agent uses the sandbox. Its keys are `apt` (system packages through apt-get), `cargo` (Rust), `gem` (Ruby), `go` (Go modules), `npm` (Node.js) and `pip` (Python), executed in that alphabetical sequence. Entries may pin versions, as in `"express@4.18.0"` for `npm` or `"hyperfine@1.18.0"` for `cargo`. In `limited` mode the field requires `allow_package_managers` to be `True`, or the request fails with a 400 error.

**`networking`.** The `config` field that controls outbound network access from the sandbox. It has two modes.

**`limited`.** The mode that permits only the hosts in `allowed_hosts`. Turning on `allow_package_managers` or `allow_mcp_servers` grants additional access. Choose it unless the agent must visit sites that cannot be listed beforehand.

**`unrestricted`.** The mode with full outbound access except for a general safety blocklist. Review its risks before selecting it.